**To save setup time, I run all my Claude agent eval cases in one working directory and one database. Is reusing them really harmful?**

Yes. Each trial, meaning each (case, rep) pair or one repetition of one test case, should begin in a fresh, isolated environment. No files, database rows, git history, env vars or cached results should survive from a previous trial.

Shared state causes three kinds of damage. One case's side effects leak into another case's score. An agent can read hints left by an earlier run, such as a fix visible in git history. Results also become order-dependent, so running the same cases in another sequence can change the numbers. Isolation applies between repetitions of the same case as well as between different cases.